**Q: My trick for years: low `temperature`, plus starting the assistant's reply with `{` to force JSON. Will that carry over from Claude Haiku 4.5 to Claude Haiku 5.5?**

Expect trouble with both. Writing the start of the assistant's reply is assistant message prefill, and it can return a 400 error on Claude Haiku 5.5 (released October 7, 2026). The sampling parameters `temperature`, `top_p`, and `top_k` can each do the same, so take them out when you migrate.

Multi-turn code has one more hazard. If a request sends thinking blocks back after you changed `system`, `tools`, or earlier turns, Claude Haiku 5.5 can reject it with a 400 error as well. This is easy to hit because adaptive thinking is on by default, so responses can contain thinking blocks you never asked for.